**I read that Zingage gave Claude full autonomy at first and then had to write down its rules. Did I get that right?**

You did. Victor Hunt, Zingage's co-founder and CEO, told the story in Anthropic's "The Claude Code guide for startups" (August 20, 2026). Early on, he said, Zingage gave Claude full autonomy and it shipped plausible code fast, but "it drifted from our architecture in ways that looked right but weren't." The team responded by writing down every invariant: how they frame problems, what has to be true no matter what, and how to prove something works instead of trusting a confident answer. Hunt described the result as "567 lines of how this team thinks."